`AnthropicBedrockMantle` is the Python and TypeScript SDK class required for AWS SigV4 signing of requests to Claude in Amazon Bedrock (the `bedrock-mantle` endpoint). Each remaining SDK has a counterpart:

| SDK | Required for SigV4 |
| --- | --- |
| C# | `AnthropicBedrockMantleClient` |
| Go | `bedrock.NewMantleClient()` |
| Java | `BedrockMantleBackend` |
| PHP | `MantleClient` |
| Ruby | `Anthropic::BedrockMantleClient` |
| Rust | `bedrock_mantle::Client` |

The standard SDK client is no substitute here, since pointing it at `bedrock-mantle` supports bearer-token authentication only.